A backend developer named Tomasz is writing a small wrapper around the Claude API's organization endpoints. His helper function expects every resource to have an ID, so he has spent half an hour hunting for an identifier to append to one settings path and for a list call that might reveal it.

No such identifier is needed. Compliance Settings in the Claude API is a singleton resource, meaning that each organization has exactly one. The beta Get Compliance Settings endpoint therefore addresses it with a fixed path and nothing after it:

```bash
curl https://api.anthropic.com/v1/organizations/compliance_settings \
    -H 'anthropic-version: 2026-10-21' \
    -H "Authorization: Bearer $ANTHROPIC_API_KEY"
```

Tomasz can drop the ID argument from his helper for this resource. The object that comes back is his organization's only Compliance Settings, and its `state` field shows whether the Compliance API is enabled.